Stopwatch timings are all that a wine-pairing app's developer has to judge whether the long cellar list is being reused between requests, and the numbers jump around too much to settle it.

The Claude Messages API reports prompt caching activity in each response's usage object. In the Anthropic Python SDK, `response.usage.model_dump_json()` renders that object as JSON for printing:

```python
import anthropic

client = anthropic.Anthropic()

response = client.messages.create(
    model="claude-opus-5-6",
    max_tokens=1024,
    system=[{
        "type": "text",
        "text": "...full cellar list and pairing notes",
        "cache_control": {"type": "ephemeral"},
    }],
    messages=[{"role": "user", "content": "What goes with grilled lamb?"}],
)
print(response.usage.model_dump_json())
```

Three fields answer the question. `cache_creation_input_tokens` counts tokens written to the cache, `cache_read_input_tokens` counts tokens read from it, and `input_tokens` here counts only the user message. A first run shows the cellar list as a write with 0 reads. A second run within the default 5-minute lifetime shows it as a read with 0 new cache creation.